**Decision guide: can an MCP tool call start a background task here?**

In Claude, an MCP tool call can start a long-running task in the background, and Claude collects the result once the task is ready. Four questions, based on the Claude changelog, show whether a given setup qualifies.

**1. Does the connector support tasks?**
This is the precondition. The capability is announced only for connectors with task support, so check this first.

**2. Which plan is in use?**
- Pro, Max, or Ultra: background tasks are generally available.
- Team or Enterprise: background tasks are rolling out to these organizations, which is a different status from general availability.

**3. Is the work happening in one of the named settings?**
The changelog names two of them: new chats in the unified Claude experience, and Claude Code on the web.

**4. Is the work happening somewhere the feature is excluded?**
For now, the changelog says, background tasks don't work in some places, including these three:
- project threads
- incognito chats
- Claude Code's cloud scheduled tasks

The word "including" means these are examples, so the list of three should not be treated as complete. The phrase "for now" marks the exclusions as the state of things at the time of the announcement.

Questions 3 and 4 both mention Claude Code and are easy to confuse. Claude Code on the web is a supported setting, while Claude Code's cloud scheduled tasks are among the places where background tasks don't currently work.